Health insurance payers receive prior authorization (PA) requests from providers and have to check whether each service is medically necessary under a coverage policy. To help automate that review for the payer professional, Anthropic's anthropics/healthcare GitHub repository offers a Claude Code skill that takes in the requests, tests medical necessity against coverage policies, and drafts fully documented proposed decisions for a person to review and sign off. It is the Prior Authorization Review Skill, found under `skills/prior-auth` in the Claude for Healthcare plugin.